On an architecture-rendering service, the staging server finishes a firm's approval using the production callback address by mistake. The call fails, the developer corrects the address and resends the same code, and it fails again.

In Linked billing on Claude Platform (beta), the code exchange returns `invalid_grant` when the redirect URI or the PKCE code verifier was wrong, or when the code expired or was already used. Codes last 5 minutes. A wrong redirect URI or verifier uses up the code, so a corrected resend can't succeed and the firm has to approve again. The redirect URI in the exchange must be the one from the pushed authorization request that started the approval.

A timeout is handled differently. If the exchange with `auth.claude.com` timed out rather than returning an error, the back end should send the same code once more.